Henrik works on a fifteen-year-old billing codebase full of old quirks. He worries that an automated reviewer will blame his small change for every flaw nearby and repeat what his linter already reports.

Anthropic's Code Review Plugin treats six categories as false positives and filters them out of `/code-review` results:

- pre-existing issues not introduced in the PR
- code that looks like a bug but isn't
- pedantic nitpicks
- issues that linters will catch
- general quality issues, unless they are covered in CLAUDE.md
- issues with lint ignore comments

The first and fourth items address Henrik's two worries directly. The fifth carries a condition: CLAUDE.md files hold the repository's guidelines, and a general quality concern is exempt from this filter when one of those files covers it. If Henrik's team cares about a particular quality rule, writing it there brings it into the review.